**Q: Does the claude-for-legal trademark clearance skill give a non-lawyer anything to take to an attorney? I'd like that first meeting to be short.**

A: It does. When the user's Role is Non-lawyer, the `clearance` skill in the ip-legal plugin of Anthropic's claude-for-legal repository tells Claude to generate a 1-page brief to bring to an attorney, with the stated aim of cutting the time the conversation takes. The brief covers:

- the proposed mark
- the goods/services and classes
- any knockout issues, meaning intrinsic bars such as a generic or descriptive mark
- any similar marks that surfaced
- what was and wasn't searched
- the three questions to ask the attorney

The skill is a first-pass triage, so the attorney still has to evaluate the mark before anyone adopts it.